More than 900,000 installs is the figure Anthropic gave for one of its products at the time it announced new workflows and integrations for it. The count covers the period since a May launch, when the offering arrived as connectors and ready-to-run workflows meant to put Claude inside the tools that business owners depend on. That product is Claude for Small Business.